Before a planning meeting, a medical writer has been asked to summarize what comparable studies exist for a new device and what the FDA has said about such products. Nobody wants a draft study plan yet.

Research Only Mode of the clinical-trial-protocol-skill, part of Anthropic's life-sciences repository, is built for this scope. It runs two steps:

- Step 0, Initialize Intervention, collects the device or drug information.
- Step 1, Research Similar Protocols, finds similar trials, FDA guidance and published protocols.

The deliverable is a comprehensive research summary, provided as a formatted .md (markdown) artifact. To get it, the writer invokes the skill, selects "Research Only" from the main menu and provides the information about the device. The protocol-writing steps, 2 through 5, belong to Full Protocol Mode and are not part of this mode.